Two colleagues at a translation agency disagree about where version numbers should come from. One wants to browse the vendor's registry and grab what looks newest for the glossary server's link to Claude. "If it's signed, it's the right one," he argues.

A valid signature doesn't prove that. With an MCP tunnel in Claude Enterprise, older signed releases also pass the signature check, so values picked from the registry can verify cleanly and still belong to a release that he never intended to deploy.

The MCP tunnel releases page is the place to take four values from: the chart version and three digests, one each for the Helm chart, `tunnel-gateway` and `tunnel-client`. Each digest starts with `sha256:`. He puts them in place of `<chart-version>`, `<chart-digest>`, `<gateway-digest>` and `<client-digest>` in the cosign verification commands and again in the later image build commands.